**Pairing session: "Can we just rename it?"**

Two developers are looking at a custom Agent Skill, a `SKILL.md` file with supporting scripts that their team uploaded to the Claude API.

**Priya:** The frontmatter says `name: slide-helper`, but the Skill now handles all our decks. I want to edit the name and push a version.

**Tom:** A version can't do that. The `name` in a new version's `SKILL.md` has to equal the Skill's existing name.

**Priya:** So a different name means a separate Skill. How about `Anthropic Deck Builder`?

**Tom:** That breaks the rules three ways. Capitals and spaces are out, since `name` takes lowercase letters, numbers and hyphens only. And `anthropic` is reserved, along with `claude`. XML tags aren't allowed either, and the limit is 64 characters.

**Priya:** `deck-builder`, then. Does anything else depend on the name?

**Tom:** The container path. Files are copied to `/skills/{skill-name}/`, so anything that refers to `/skills/slide-helper/` needs to say `/skills/deck-builder/`. Anthropic's PowerPoint Skill follows the same pattern at `/skills/pptx/`.

**Priya:** Once the new Skill is uploaded, I'll remove the old one from Python:

```python
import anthropic

client = anthropic.Anthropic()
client.skills.delete(skill_id="skill_01AbCdEfGhIjKlMnOpQrStUv")
```

**Tom:** Wait until every caller has moved. That call deletes the Skill and all its versions together, including any version a production request has pinned. Custom Skills are shared across the whole workspace, so ask the other teams whose API keys reach it whether they still use `slide-helper`.